Streaming is required for large outputs on Claude Opus 4.6, an older Opus model on the Claude API whose max output is 128K tokens. The model has a 1M context window for input. For thinking, Claude Opus 4.6 supports adaptive thinking, and that is the recommended mode on it.